**Who bills for the customer's bucket**

Reads, writes and key operations, along with any applicable network transfer, are billed as usual by the customer's cloud provider when the customer supplies storage for Claude inputs and outputs. The storage lives in the customer's own account and may be Amazon S3 or Google Cloud Storage, with the choice depending on where Claude is used. This is how storage works in Anthropic's Enterprise Frontier Safeguards (EFS).